**Q: Steps to tie Claude API requests to individual end customers?**

Use user profiles, which let Anthropic tell one end customer's traffic from another's. The work happens in the code that serves those customers, and it has four parts:

1. Call `POST /v1/user_profiles` once for each end customer.
2. Save the opaque ID that comes back, which starts with `uprof_`.
3. Include that ID on every request you make for that customer.
4. Check that the customer's requests really do carry it.

In the Python SDK, the first step for a customer who uses your product looks like this:

```python
import anthropic

client = anthropic.Anthropic()

profile = client.user_profiles.create(
    external_user_details={"reference_id": "cust-8f2a1c", "country": "US"},
)

print(profile.id)
```